`response.usage` on a Claude Messages API response holds the token counts for the call. In the Python SDK, `response.usage.output_tokens` gives the output tokens and `response.usage.output_tokens_details.thinking_tokens` gives the thinking tokens. Anthropic's effort comparison example checks that the details object is present before reading from it and uses 0 if it is missing. The variable `response` is the return value of `client.messages.create`.

```python
details = response.usage.output_tokens_details
thinking = details.thinking_tokens if details else 0
output = response.usage.output_tokens
```